Some log collectors take a line's level from a JSON field, and the Claude apps gateway's operational log consists of human-readable `[gateway]`-prefixed lines. On a gateway server running Claude Code v2.1.319 or later, those lines can be written as one object apiece, holding `severity`, `time`, and `message`. The listening message then looks like this:

```json
{"severity":"INFO","time":"2026-11-04T17:03:21.512Z","message":"claude gateway listening on http://0.0.0.0:8080"}
```

To get this output, put the following variable in the gateway's environment:

```bash
CLAUDE_GATEWAY_LOG_FORMAT=json
```